For a developer who wants to build, observe, evaluate, and optimize agents and to view Claude traffic in an Amazon product, the partner that Anthropic lists is Amazon CloudWatch Omni. The Claude API and the Anthropic SDK produce OpenTelemetry traces, each one recording a single request as a series of steps called spans. Those traces reach CloudWatch Omni over the OpenTelemetry Protocol (OTLP).